Leila manages infrastructure for an engineering firm on Claude's Enterprise plan. Staff want Claude to query a privately hosted parts catalog, and she would rather not open inbound ports to make that happen.

An MCP tunnel suits this case. The catalog is exposed by a remote MCP (Model Context Protocol) server that Claude reaches through a custom connector. For a server on a private network, one approach is to allowlist Anthropic's IP addresses in the firewall so Claude's inbound connections get through. Enterprise plans can use an MCP tunnel instead, which removes the need to open inbound ports. To get access, Leila contacts her Anthropic account team. There is one exclusion: MCP tunnels aren't available to HIPAA-ready organizations.